Picking a model for an agent starts with checking whether its ID is supported. Among IDs in the 4 series, six qualify: `claude-opus-4-8`, `claude-opus-4-7`, `claude-opus-4-6`, `claude-opus-4-5-20251101`, `claude-sonnet-4-6` and `claude-haiku-4-5-20251001`. In the 5 series the choices are `claude-fable-5-2`, `claude-fable-5-1`, `claude-fable-5`, `claude-mythos-5-2`, `claude-mythos-5-1`, `claude-mythos-5`, `claude-opus-5-6`, `claude-opus-5-5`, `claude-opus-5`, `claude-sonnet-5-6`, `claude-sonnet-5-5`, `claude-sonnet-5` and `claude-haiku-5-5`. Adding `claude-mythos-preview` completes the set of models that Claude Managed Agents (beta) supports.